Which transactions need attention before the books close depends on the ledger in use. Zoho Books shows it through the `uncategorized_transactions` count on each bank account, while Xero shows it through bank lines that remain unreconciled at month end. QuickBooks shows it through its Needs Review flag and through uncategorized lines: "Uncategorized," blank, or "Ask My Accountant." Anthropic's small-business plugin relies on these ledger-specific signals in its month-end-prep skill.